**Serving tokens and APIs from one host with Claude Tag**

An organization whose OAuth 2.0 token endpoint shares a host with its APIs can still connect it as an authorization server in Claude Tag, as long as the endpoint's address has its own folder. In `https://auth.example.com/oauth2/token`, that folder is `/oauth2`. Without such a folder, the endpoint has to move to a host separate from the APIs. These two arrangements are what clear the **Federated agent access** page's error "The allowed hosts can't include the token endpoint's host".